An intern named Kofi has been asked to get a Windows program to join a video meeting. He faces a folder of guides and has no idea which to open first.

The `zoom-meeting-sdk-windows` skill in the partner-built Zoom plugin (GitHub repository anthropics/knowledge-work-plugins) gives newcomers to the Zoom Windows Meeting SDK a seven-step order:

1. Read the architecture pattern (`concepts/sdk-architecture-pattern.md`).
2. Fix build errors (`troubleshooting/build-errors.md`).
3. Implement JWT token authentication (`examples/authentication-pattern.md`).
4. Fix callback issues with the Windows message loop (`troubleshooting/windows-message-loop.md`).
5. Implement the required virtual methods (`references/interface-methods.md`).
6. Optionally, capture video (`examples/raw-video-capture.md`).
7. Troubleshoot any remaining issues (`troubleshooting/common-issues.md`).

The pattern comes first because, according to the skill, it applies to all features. Kofi can skip step 6 if his program does not need video. The last guide holds a diagnostic checklist and error code tables.